**Pre-launch checklist: a consumer of Message Batch results**

Go through these items before shipping a Python service that collects output from the Message Batches API, the Claude API feature that processes Messages requests asynchronously in bulk.

**Does the service wait until processing is over?** It should retrieve the batch in a loop, stop when `processing_status` equals `"ended"`, and pause between checks:

```python
import time
import anthropic

client = anthropic.Anthropic()
MESSAGE_BATCH_ID = "msgbatch_01HkcTjaV5uDC8jWR4ZsDV8d"

while True:
    message_batch = client.messages.batches.retrieve(MESSAGE_BATCH_ID)
    if message_batch.processing_status == "ended":
        break
    time.sleep(60)
```

**Does it account for all four result types?** Each request in an ended batch has a result of `succeeded`, `errored`, `canceled` or `expired`. The `succeeded` type means the request was successful, and it is the type that includes the message result.

**If requests use structured outputs, is the stop reason checked?** With structured outputs, a request supplies a schema for the response. In rare cases a `succeeded` result might not match that schema. Inspect the stop reason, which is the `stop_reason` field of the message, before passing the content on. On models later than Claude 5.5, a stop reason can tell you when the mismatch has happened.

**If requests use Resumable Messages, are pauses handled right away?** With that feature, a `succeeded` result can be a paused turn, which is continued with a resumption token. The token can expire soon after the batch ends. Run the pause check directly after the polling loop exits and resume any paused turn promptly, instead of leaving the results for a later scheduled job.